**I'm about to set up my first company in France and I've fallen in love with a name. Can Claude help me find out if someone already has it before I file anything?**

With the Contract-Factory — Sociétés & SIREN plugin added, it can. The plugin, listed on the Claude marketplace and provided by the French company-formation platform Contract-Factory, can check whether a company name is already taken before you incorporate. Among its tools is one named `check_name_availability`. The listing describes this in French as "vérifiez si un nom d'entreprise est déjà pris avant d'immatriculer". The plugin's company data comes from France's National Business Register (Registre National des Entreprises, RNE).